A data engineer named Olu puts his private notes in `AGENTS.override.md` and some pipeline guidance in a `.agents/` folder. Claude Code follows the team's `AGENTS.md` but shows no sign of knowing the extra material.

Claude Code, which reads `AGENTS.md` directly from v2.1.277, does not read `AGENTS.local.md`, `AGENTS.override.md`, or anything under a `.agents/` directory. It does expand `@path` imports inside each `AGENTS.md` that it reads, so Olu can move the shared guidance into an ordinary file and import it:

```markdown
@docs/pipeline-guidance.md
```

Two other behaviors apply to these files. Patterns in the `claudeMdExcludes` setting, which skips instruction files by path or glob, also cover `AGENTS.md` files. And subagents that start without project instructions start without `AGENTS.md` files too, so Olu shouldn't expect such a subagent to know the pipeline guidance.